**How to set an execution identity and MCP servers on a Managed Agents agent in Terraform**

These steps apply to the `anthropic_beta_agent` resource of the Anthropic Terraform provider, which is public beta software.

**1. Choose the execution principal.** The `execution_identity` attribute sets the principal for runs of the agent. It has two optional nested blocks, `aws_role` and `service_account`. The `service_account` block carries no attributes of its own, so it is written empty:

```terraform
execution_identity = { service_account = {} }
```

**2. Supply the role ARN if the principal is an AWS role.** Inside `aws_role`, the optional `role_arn` string holds the IAM role's ARN and may be up to 2048 characters long.

```terraform
execution_identity = {
  aws_role = {
    role_arn = "arn:aws:iam::123456789012:role/my-agent-runner"
  }
}
```

**3. Declare each MCP server.** Every entry in the `mcp_servers` list requires a nested block called `url`. That block has two optional attributes, and one of them is also called `url`:

```terraform
mcp_servers = [
  { url = { name = "docs", url = "https://example.com/mcp" } }
]
```

The outer `url` is the required block. The inner `url` is the endpoint URL of the MCP server, a string that the schema marks Sensitive. The `name` is a unique name for the server, 1-255 characters long.

**4. Reference the server from a toolset.** The `name` is what `mcp_toolset` configurations use to refer to the server. Every declared server must be referenced by an `mcp_toolset` in the agent's `tools`, and unreferenced servers are rejected, so the fragment in step 3 needs a matching toolset for `docs`.